**Columns in the lead-finder spreadsheet?**

There are 15, in a fixed order set by the output template of the lead-finder skill in Anthropic's Small Business plugin:

1. Rank
2. Company
3. Why now
4. Contact
5. Contact route
6. Contact confidence
7. Fit score
8. Signal score
9. Reachability score
10. Total score
11. Size
12. Location
13. Signal source
14. Warm path
15. Notes

The file is an XLSX prospect list. According to the template, the first six columns, Rank through Contact confidence, are what gets used, and the rest is evidence.